**Why would Cove run two Claude models when one seems simpler?**

Cove, a visual AI workspace, needed both advanced reasoning ability and fast response time, and its team balanced those needs with a dual-model architecture that gave each model specific functions. Claude 3.5 Sonnet was used for much of the core reasoning. Claude 3 Haiku was used for real-time interactions where speed and cost are key. Co-founder and engineering lead Mike Chu described the sequence: "After Claude 3.5 Sonnet generates an answer, we immediately trigger Claude 3 Haiku for quick suggestions, creating a seamless experience for users."